Automated security reviews are a set of Claude Code features that help developers identify and fix vulnerabilities in their code. Their aim is to catch security problems before the code reaches production, either on demand with the `/security-review` command or on pull requests through GitHub Actions. The reviews find many common vulnerabilities, but they are meant to complement a team's existing security practices and manual code reviews, and they should not replace either one.